The `agent` parameter on Managed Agents (beta) session create names the saved agent that the session uses, and it accepts three forms. A bare string such as `agent="agent_abc123"` selects the agent's latest version. A pinned reference, `{type: "agent", id, version}`, selects one specific version. An object whose `type` is `agent_with_overrides` references the agent and overrides chosen fields for that session only.